**Configuration Review: A "Contractors" Custom Role on Claude Enterprise**

A colleague proposes a custom role for contractors whose member role is set to "Custom." The reviewer's comments follow each proposed setting.

*Proposed: turn chat off and grant Claude Code.*
This works, but tell the contractors what to expect. They won't see Claude's chat interface and will arrive on their settings page at sign-in, with Claude Code available from there and from its apps. Chat is enabled by default in custom roles, so switching it off is a deliberate step.

*Proposed: block code execution on the Connectors tab.*
Wrong tab. Connector permissions don't reach built-in tools. Code execution and web search are set on the Capabilities tab.

*Proposed: set "All connectors" to "Custom."*
Fine, with one maintenance cost: each connector added later is treated as "Blocked" for this role until it is set. With "Always allow," "Needs approval," or "Blocked" on that row, a new connector would inherit the level automatically.

*Proposed: hide one model by disabling it in Organization settings > Models.*
Too broad. An organization-level disable removes the model for everyone, including Owners and Admins. A model also disappears from a member's picker when none of their custom roles grant it, so leave it out of the contractors' roles instead.

*Proposed: add Cowork later, with "Allow for all tasks" for connector tools.*
Role grants alone won't enable that. Write-capable tools depend on Cowork's organization setting Allow "Always allow" for connector tools, which is off by default. Until it is on, the option is grayed out and saved always-allow preferences are ignored. Read-only tools escape the gate only when annotated as read-only, which most custom connectors don't do.